Forty applications went out in one weekend, and none drew a reply. Devon, a marketing major, had pasted each job ad into an AI, asked for a resume and cover letter, and sent the results unedited.

Claude Academy's AI Fluency for Students course warns about this shortcut in its "AI in career planning" lesson. Generic AI-generated resumes and cover letters are easily spotted and ineffective, because employers can recognize them immediately. The lesson does not rule out AI support for applications. It asks that every representation of yourself remain authentic and keep your unique voice.

Devon can still work with Claude, but in the roles where the lesson says AI excels: research, brainstorming and practice. He might brainstorm which of his real experiences fit a role, then make sure that the finished letter describes him truthfully and reads like him.